The refusal "This workspace already has a different external key attached." protects a fixed pairing between a Claude workspace and its customer-managed encryption key (CMEK). Anthropic returns it when someone tries to attach another key to a workspace that has one. A workspace's key can't be replaced, so repeating the attempt doesn't help. A developer who needs the other key creates a new workspace for it.